**The item page in Claude Organization settings**

An item's page opens when an Owner of a Claude Team or Enterprise organization selects a row on the **Inventory** tab of **Plugins & skills**, or on the **Plugins** page, in **Organization settings**. For a plugin or skill that the organization uploaded or syncs, the page shows the item's availability and any group settings, what the item connects to, and its versions. Each version carries its date, who added it, and how it arrived, such as a GitHub push or an upload.